# Worked Example: Fixing a Failed Join in the Zoom Video SDK for Linux

Suppose a Linux app built on the Zoom Video SDK reports "Failed to join session" with no further details. The Zoom plugin's Linux troubleshooting guide, in the anthropics/knowledge-work-plugins repository, names four causes: an invalid JWT (JSON Web Token), a session name that doesn't match the token's `tpc` claim, wrong SDK credentials, or an expired token. Its remedy is to regenerate the token:

```python
import jwt
import time

payload = {
    "app_key": SDK_KEY,
    "iat": int(time.time()) - 30,
    "exp": int(time.time()) + 7200,
    "tpc": "exact-session-name",  # MUST match sessionName
    "role_type": 1  # 0=participant, 1=host
}
token = jwt.encode(payload, SDK_SECRET, algorithm="HS256")
```

In this payload, `app_key` carries the SDK key, `iat` is set 30 seconds before the current time, and `exp` is set 7200 seconds after it. The `tpc` value has to match `sessionName` exactly. A `role_type` of 1 joins as host and 0 joins as participant. The token is signed with the SDK secret using HS256.

If the message is instead "Authentication failed", the guide says to verify the SDK_KEY and SDK_SECRET used to generate the token. When a numeric code is available, it narrows the problem: 1001 (Auth_Error) means authentication failed, 1003 (Auth_Wrong_Token) means the JWT is invalid, 1004 (Auth_Expired_Token) means it expired, and 3001 (Session_Join_Failed) means the join failed.

A session may also require a password. Code 3008 (Session_Need_Password) signals that one is required, and it is supplied on the session context:

```cpp
session_context.sessionPassword = "password";
```

Code 3009 (Session_Password_Wrong) means the supplied password is wrong.